Every time a new customer connects to Ingrid's protected accounting server, she emails them the address of the system that issues access tokens, and they paste it into a config file. Her server speaks the Model Context Protocol (MCP) over HTTP, and the manual step breaks whenever the address changes.

OAuth 2.0 Protected Resource Metadata (RFC 9728) replaces the email. Under the MCP authorization specification, version 2026-07-28, MCP servers MUST implement it, and it is how they advertise their associated authorization servers. MCP clients MUST use it for authorization server discovery. A 401 response can point to the metadata:

```http
HTTP/1.1 401 Unauthorized
WWW-Authenticate: Bearer resource_metadata="https://mcp.example.com/.well-known/oauth-protected-resource",
                         scope="files:read"
```

Once Ingrid's server implements RFC 9728, conforming clients learn the authorization server's location from that metadata.